At a city permits office, a clerk has four agent requests to sign off. An applicant's new message is forwarded to the session, the status jumps to `running`, and seconds later it is idle again with no reply from the agent. The developer files it as a bug.

Claude Managed Agents with async tools (beta, header `managed-agents-2026-04-01`), where tool calls come from scripts, allows this sequence. Answering the last call that waits on you takes a thread from `requires_action` to `running`, but four kinds of input can do it sooner:

- an answer to just one call
- an accepted message
- a message from inside the session
- an update that removes a waiting call's tool

The other calls can still be waiting, and the thread can go idle again without a response. Track the clerk's sign-offs by call instead of treating `running` as proof that all four were answered.